**"Failed to spawn Claude Code process: spawn node ENOENT" — what now?**

My TypeScript script using the Claude Agent SDK fails with exactly that message. I'm not launching Claude Code myself, so I'm confused about why it's even mentioned.

**Answer:** Claude Code appears in the error because the Claude Agent SDK starts a Claude Code CLI process as a subprocess, using a Node.js binary to do so. The fix given with the SDK's Hello World example is to set `executable`, the `query()` option that names that binary, to `node`:

```typescript
options: {
  executable: "node",
  // ... other options
}
```

For other "ENOENT" errors on spawn, check that the working directory set in `cwd` exists, since the SDK requires that too.